**Finding a request's files or sessions in the Claude Console**

*A teammate sent me a log line with an `anthropic-workspace-id` value and asked me to find the file that request uploaded. I'm clicking around the Console and not sure where to start.*

Turn the ID into a workspace name first, then switch to that workspace. Open the Workspaces page in the Claude Console (`platform.claude.com/settings/workspaces`), find the `wrkspc_` value in the **ID** column, and note the name. The default workspace is listed there too. Next, go to a page such as Files (`platform.claude.com/files`) and choose that name in the workspace picker.

The same lookup helps you locate a request's other resources, such as sessions, message batches and skills.